**Can hookify do anything about the agent finishing before the work is complete?**

That is the purpose of the `stop` event in the hookify plugin. A rule with `event: stop` matches when the agent wants to stop, and the `/hookify` command file describes this event as the one for completion checks. For such rules, the file's pattern tip is to check for missing steps, either by looking at the transcript or by checking completion criteria. It gives no sample regular expression for this event, unlike its tips for `bash` and `file` rules. Among its examples of descriptive rule names is `require-tests-before-stop`, which shows the kind of missing step a stop rule can target.